Three Opus models, two Sonnet models and one Haiku model can receive a system instruction partway through a Messages API conversation on Microsoft Foundry (hosted on Azure). The Opus models are Claude Opus 4.8, Claude Opus 5 and Claude Opus 5.5. The Sonnet models are Claude Sonnet 5.5 and Claude Sonnet 5.6, and the Haiku model is Claude Haiku 5.5. With any of the six, a `{"role": "system"}` entry placed later in `messages` is applied as a system instruction. Anthropic calls such entries mid-conversation system messages.